A coupon verification service approves only retailer domains before its agent opens an address. One coupon link on an approved retailer's page forwards the browser to a machine on the company's private network, and the approval function never objects.

This is a known limit of the URL policy in the browser toolset, a beta class in Anthropic's Python and TypeScript SDKs. The policy checks only the URL in a `navigate` call. A redirect or a link Claude clicks can still reach private network ranges, link-local addresses such as the cloud metadata address `169.254.169.254`, and loopback (`localhost`, `127.0.0.1`).

The service needs more layers. Its driver should intercept requests and apply the policy's rules to them, using a hook that sees redirect hops. Egress rules on the container can block the link-local and private addresses, though rules enforced outside the container can't block loopback.